Watching a long-running build tool eat more memory with each run, a platform engineer wonders whether changing languages has ever measurably cured that kind of problem. One reported case is Bun, which Jarred Sumner migrated from Zig to Rust using Claude Code. Anthropic said in July 2026 that every memory leak the team's tooling can detect had been fixed in the Rust port. One benchmark of 2,000 repeated builds dropped from 6,745 MB of memory to 609 MB. The claim covers leaks that the tooling can detect, and the figures come from a single benchmark. Anthropic names manual memory management as the gap between the two languages: in its example, a Zig caller that forgets to free a buffer still compiles, while Rust drops the buffer automatically.